An instructor preparing a workshop on reading long documents wants an exercise where students work out what paperwork a fictional driver must supply after a car is stolen. She turns to the sample Acme Insurance manual in the Claude Cookbooks' `cost_optimization/assets` folder.

Section 2, "Claim Intake & Documentation Requirements", has the answer in two layers. Subsection 2.1 lists what the made-up insurer requires in every First Notice of Loss (FNOL), including the policy number, the date, time and location of loss, and damage photos from at least 4 angles. Additional documentation follows by claim type, beginning in 2.2 with collision and comprehensive claims. For theft, which the manual places under comprehensive, 2.2 adds a mandatory police report, all keys/fobs and a completed Affidavit of Vehicle Theft (form CLM-118). Students combine both lists, remembering that these requirements are illustrative.